**Uncited benchmark figures in an @claude plugin**

A specific performance number or a benchmark claim needs a citation before it can appear in a plugin's skill file, and without one it stays out. Detail belongs in the API reference docs, while the skill's own prose remains qualitative. These two rules govern `SKILL.md`, the file holding a plugin's connection guide and core operations, under the contributing guidelines of anthropics/claude-tag-plugins, the repository of plugins that connect @claude to SaaS services.